Assuming that each newer Claude model caches shorter prompts than its predecessors leads to silent cache misses. The threshold was 1024 tokens on Opus 4, yet it is 4096 tokens, the highest of any model, on Opus 4.5, Opus 4.6 and Haiku 4.5. A team that routes a 3K-token prompt to Haiku 4.5 or Opus 4.6 gets no cache entry and no error, although Sonnet 4.6, Opus 4.8 and Claude Opus 5 would store it. Look up the minimum cacheable prefix for each model individually.